**What should I actually type to get an account brief out of Claude Cowork?**

First time trying this. A prompt I can copy would help.

**Answer:** Here is one for an example account named Northwind. Swap in your own account name:

```
Build a one-page account brief on Northwind. Pull from Salesforce, recent news, the 10-K, their exec LinkedIn posts, and our last call notes. Cover what they do, what's changed in the last quarter, where we fit, and three openers for the first call. Save it to the account folder.
```

Before running it, add the Salesforce connector and put your call notes and the saved 10-K in a folder on your machine, then point Claude at that folder. The prompt works whether or not you have the Sales plugin.